**Zoom, Zoom Docs and Whiteboard MCP servers**

The Zoom MCP server, the Zoom Docs MCP server and the Whiteboard MCP server are separate surfaces, according to the partner-built Zoom plugin's MCP error reference. Their endpoints, in that order, are:

```
mcp-us.zoom.us/mcp/zoom/streamable
mcp.zoom.us/mcp/docs/streamable
mcp-us.zoom.us/mcp/whiteboard/streamable
```

For Whiteboard-specific auth, scopes and identifier mapping, the reference sends readers to the plugin's dedicated Whiteboard MCP skill.